**Four wrong assumptions about credentials and renewal in MCP tunnels setup**

Each claim below sounds plausible for the `setup` binary of MCP tunnels (research preview on Claude Platform), and each is incorrect.

**"Renewing the server certificate goes through the Claude API."**
It does not. `setup renew-cert` makes no API calls. It takes the certificate authority (CA) that is already stored and signs a new server certificate with it.

**"A nightly renewal job skips the work when the certificate is still fresh."**
That happens only when you ask for it. `--renew-before` defaults to `0`, which means always renew, so an unflagged nightly job issues a certificate every night. Adding a threshold changes that:

```bash
docker compose run --rm setup renew-cert --output=dir:/path --renew-before=720h
```

This run does nothing while the current certificate has more than 30 days of validity left.

**"Setting both identity token variables gives `setup init` a fallback."**
`setup init` authenticates through Workload Identity Federation (WIF), which exchanges an identity token for an access token. The identity token has to come from exactly one variable: `ANTHROPIC_IDENTITY_TOKEN_FILE` or `ANTHROPIC_IDENTITY_TOKEN`. Pick one and leave the other unset.

**"The service account has to be named explicitly."**
`ANTHROPIC_SERVICE_ACCOUNT_ID` is not required, since the setup component derives the service account from the federation rule. The variables that `setup init` does read alongside the identity token are `ANTHROPIC_FEDERATION_RULE_ID`, `ANTHROPIC_ORGANIZATION_ID` and, optionally, `ANTHROPIC_WORKSPACE_ID`.